Joaquín, a grant writer, copied his Claude history into the new desktop setup three weeks ago and kept chatting in claude.ai. His recent conversations haven't appeared in the desktop app, and he is afraid that repeating the process will give him two of everything.

The import from claude.ai into Claude Desktop on 3P (Claude Desktop on a third-party provider) is a one-time copy and doesn't stay in sync. It can be run again to pick up newer chats without creating duplicates.

The date that matters is the cutoff date, the last day users can access work in claude.ai. The organization leaving Claude Enterprise sets it. Joaquín should open Settings > Import & export, click "Import…", and rerun the import on that day. Anything the import doesn't cover, such as uploaded files and personal instructions, he should move by hand before the cutoff date.